**Q: My change to Claude Code Action alters some existing behavior, but I figure anyone on `@v1` is insulated from it until they choose to upgrade. Can I skip flagging it?**

No, that assumption is mistaken. Workflows on `@v1` get each release of Claude Code Action straight away.

For that reason, the contributing guide for anthropics/claude-code-action says to add the `breaking-change` label to a pull request if a workflow that works today could fail or behave differently after upgrading, with no change on the workflow's side. The test covers different behavior as well as outright failure, and it applies when either one could happen. Since `@v1` workflows receive the release immediately, the guide calls this their only warning.